The Claude Marketplace features Claude-powered tools for enterprise customers. An organization that already has a commitment with Anthropic can use some of that commitment to purchase solutions from Anthropic's customers, the companies that build products on Claude. Anthropic gives two aims for this arrangement: simplifying procurement and consolidating AI spend.